Claude Code 0.2.47 added two keyboard actions built on the Tab key to Anthropic's terminal coding tool. Pressing Tab auto-completed file and folder names. Pressing Shift + Tab toggled auto-accept for file edits. The same release also introduced automatic conversation compaction, and a later version, 0.2.75, improved the performance of filename auto-complete.